**`ANTHROPIC_GOOGLE_CLOUD_PROJECT` and `ANTHROPIC_GOOGLE_CLOUD_LOCATION`**

`ANTHROPIC_GOOGLE_CLOUD_PROJECT` gives Claude Code your Google Cloud project ID when it uses Claude Models on Google Cloud (Anthropic managed). It is recommended rather than required, and when it is missing Claude Code uses `GOOGLE_CLOUD_PROJECT`. `ANTHROPIC_GOOGLE_CLOUD_LOCATION` is an optional environment variable for the same provider. It sets the location that appears in the request URL, and its default is `global`.